# From a Plain-English Brief to Claude API Domain Lists

A product manager writes: "The assistant may search the blog at example.com and the Python docs, and may read full pages from both sites." The following Python SDK request translates that sentence.

```python
client = anthropic.Anthropic()

response = client.messages.create(
    model="claude-opus-5-6",
    max_tokens=4096,
    messages=[{"role": "user", "content": "How does our blog explain virtual environments?"}],
    tools=[
        {
            "type": "web_search_20250305",
            "name": "web_search",
            "allowed_domains": ["example.com/blog", "docs.python.org"],
        },
        {
            "type": "web_fetch_20250910",
            "name": "web_fetch",
            "allowed_domains": ["example.com", "docs.python.org"],
        },
    ],
)
```

**"May search" becomes an allow list.** `allowed_domains` sits on the tool object. Its counterpart, `blocked_domains`, cannot appear in the same request. If the organization keeps an allowed list in the Claude Console, these entries must be a subset of it, or the API returns a validation error.

**"The blog" becomes a path, for search only.** Web search supports subpaths, so `example.com/blog` matches `example.com/blog/post-1`. Web fetch compares domains alone and would never match that entry, so its list names `example.com`, which also admits subdomains such as `docs.example.com`. A specific subdomain like `docs.python.org` restricts results to that subdomain.

**Spelling follows fixed rules.** The scheme is left off. A wildcard may appear in the path (`example.com/*`) but never in the domain (`*.example.com`). Invalid formats return a 400 `invalid_request_error`.

**Pasted names get checked.** A Cyrillic `а` turns `amazon.com` into the identical-looking but different `аmazon.com`, a homograph that can slip past filters. Entries stay ASCII-only, and existing ones are audited.

**The versions carry a property of their own.** Both basic versions shown are eligible for Zero Data Retention (ZDR). The `_20260209` and later versions are not by default, because their dynamic filtering relies on code execution internally. Publishers might still retain URL parameters when web fetch retrieves their pages.